# Credential resolution: first match wins

A developer's machine often holds several credentials at once, such as an exported API key and a profile, which is a stored set of settings and tokens. The Anthropic CLI (`ant`) chooses among them by walking a fixed list and stopping at the first source it finds:

1. `ANTHROPIC_API_KEY` or `--api-key-stdin`
2. `ANTHROPIC_AUTH_TOKEN` or `--auth-token-stdin`
3. The profile named by `--profile` or `ANTHROPIC_PROFILE`
4. Workload Identity Federation environment variables
5. Claude Models on Google Cloud (Anthropic managed) settings
6. Claude Platform on AWS settings
7. Microsoft Foundry settings (`ant` 2.6.0 or later)
8. Amazon Bedrock settings (`ant` 2.15.0 or later)
9. The active or default profile on disk

A profile appears twice. Named explicitly, it outranks federation and every cloud platform. Merely active on disk, it is the last resort.

## The flag exception

Starting with `ant` 2.17.0, `--profile <name>` departs from the list. A request carrying the flag ignores `ANTHROPIC_API_KEY`, `ANTHROPIC_AUTH_TOKEN` and `ANTHROPIC_BASE_URL`. If the profile does not exist or is not logged in, the request fails, except when `--api-key-stdin` or `--auth-token-stdin` provides a credential. Naming the profile through `ANTHROPIC_PROFILE` leaves those three variables in charge, and `ant beta:worker` ignores the flag.

## The SDKs

Current Anthropic SDKs use the same sequence with `ant`'s platform steps removed. Older releases differ in one place: Python before 2.0, TypeScript before 1.0 and PHP before 1.0 try the active profile ahead of Workload Identity Federation, and those TypeScript releases also try a `default` profile there. With such an SDK, a machine that has both an active profile and federation variables tries the profile first, while `ant` picks federation.